**The shape of a Linear GraphQL request**

The Linear plugin in the anthropics/claude-tag-plugins GitHub repository includes a skill called linear-api, whose API reference describes the Linear GraphQL API. Every call goes to a single endpoint, `POST https://api.linear.app/graphql`, with `Content-Type: application/json`. The form of the `Authorization` header depends on the credential. A personal API key is sent bare, as `Authorization: ${LINEAR_API_KEY}`, with no "Bearer" prefix. An OAuth2 token is sent as `Authorization: Bearer <token>`.

Reads that return lists follow one pattern. Each list field is a connection, a paged list that accepts `first` and `after` (or `last` and `before`), along with `orderBy` and `filter`. The result holds the items in `nodes` and the paging state in `pageInfo { hasNextPage endCursor }`. On the `issues` connection, `first` sets the page size up to a maximum of 250, `after` takes the cursor found in `pageInfo.endCursor`, `orderBy` is either `createdAt` or `updatedAt`, and an `includeArchived` argument is also available.

```graphql
issues(first: 50, after: "cursor", orderBy: updatedAt, includeArchived: false) {
  nodes { id identifier title }
  pageInfo { hasNextPage endCursor }
}
```

A connection exposes only `edges`, `nodes` and `pageInfo`. No Linear connection type has a `totalCount` field, so a count is obtained by paginating and adding up the `nodes`. The payloads of `searchIssues`, `searchProjects` and `searchDocuments` are the exception, since these three do return `totalCount`.

Writes have a pattern of their own. Mutations take an `input` object and return `{ success, lastSyncId, <object> }`, and the skill's reference says to always check `success`.